**Q: Our integration reads `trust_grants` on Claude API user profiles to see program approvals. A colleague gets a `programs` field instead. Which of us is doing it wrong?**

Neither of you; the field depends on the beta header. The `programs` field of a `UserProfile` object is present when the request sends no user-profiles beta header. Under `user-profiles-2026-09-04` and earlier beta headers it is absent, and those headers serve `trust_grants` in its place. If you get `trust_grants`, drop the user-profiles beta header to receive `programs`.

That field reports the profile's standing in each Anthropic program: the `cyber` key covers the Cyber Verification Program, and the `efs` key covers Enterprise Frontier Safeguards. Either can be `null`:

```json
"programs": {
  "cyber": null,
  "efs": null
}
```